**Four misconceptions about keep-tail compaction**

On the Claude Messages API, keep-tail compaction means that an application has the older turns of a conversation summarized into a block and then sends its latest turns, unedited, after that block. The place where the history is divided is called the cut.

*"The cut can go anywhere I like."* An application that returns thinking blocks to a model with preserved thinking has less freedom than that. Thinking in the kept turns is subject to a set of conditions for kept thinking, and one of them restricts the position of the cut.

*"Only a boundary between whole turns will do."* Two positions satisfy that condition. The first lies after an assistant reply and before the `user` message that follows it. The second lies at the end of a request that the application has already made.

*"A well-placed cut guarantees valid thinking."* Consider this Python slice, where a turn is one `user` message plus its reply:

```python
KEEP_TURNS = 2
split = -2 * KEEP_TURNS
older, recent = history[:split], history[split:]
```

Here `recent` opens with a `user` message, so the cut follows a reply and the position requirement is met. Position is one condition among several, though. The thinking inside `recent` remains valid only for as long as every condition for kept thinking holds.

*"It is part of the standard API by now."* Every platform that offers keep-tail compaction marks it as beta, and only select models support it. A request opts in with a beta header, which is how Claude Platform gives access to experimental features and new model capabilities ahead of their arrival in the standard API.